**`can’t be read properly until it’s saved as UTF-8`**

A Claude Code warning that contains `can’t be read properly until it’s saved as UTF-8` concerns a file's text encoding. Claude Code is unable to read the file correctly in its current form. The fix is the one the wording suggests: save the file as UTF-8, the encoding that Claude Code asks for in the message.